**Date window and bucket rules: Claude Enterprise reports versus the Usage and Cost Analytics API**

The date window is identical on both sides: same earliest date, 456-day lookback and 31-day span. Bucket rules are stricter on the beta Usage and Cost Analytics API.

| Rule | Legacy `usage_report`, `cost_report` | Usage and Cost Analytics API |
| --- | --- | --- |
| `ending_at` with buckets | Optional with `bucket_width` | Required with `time_bucket_width` |
| Span of `1m` (per-minute) buckets | Up to 31 days | At most 24 hours per request |